**Q: I assume the human sign-off at UST is only for the healthcare product, and the telecom and banking ones go without it?**

No. The UST case study on claude.com says that in each industry, UST pairs Claude with human approval steps and audit controls. That covers healthcare, where UST CarePath turns claims and care data into next steps; telecom, where UST IntelliOps predicts cellular network failures and cuts alert noise; and banking, where UST FinX embeds Claude-powered agents in bank operations. The case study does add one specific detail for CarePath, which is that human approval comes before any member-facing recommendation, but the approval steps and audit controls apply across all three.